**Unsetting a rejected credential to use Claude Code cloud sessions**

Cloud sessions run on your claude.ai login, yet a local session may be authenticating with another credential. Should the API reject that credential when Claude Code asks for your organization's policy, the fix is to unset it, or to use a shell where it isn't set, and repeat the command. From v2.1.296, the `Cloud sessions aren't available:` message printed in your shell can give this advice and identify the credential, for example the `ANTHROPIC_API_KEY` environment variable.